Setup test requests for Enterprise Frontier Safeguards (EFS), currently in beta, exercise a new workspace on Claude Models on Google Cloud (Anthropic managed) so that you can watch data reach your bucket. Send them with no sensitive data, then confirm that objects arrive in the bucket. The result has a limit. What arrives is Sealed Safety Data, so the objects don't show that Transcripts or Safety Cases arrive. Those two have their own storage setting, **Safety Case and Transcript storage**, and you check it separately under **Cases, transcripts** on the Workspaces page.